A developer for a ticket-sales site types a throwaway bucket name into the Claude Console, planning to tidy it up once things work. She is connecting customer-owned storage for Enterprise Frontier Safeguards (EFS, in beta), which keeps a workspace's Sealed Safety Data in a bucket in her company's Google Cloud account.

The **Connect storage** dialog takes three values at this stage:

- the project's number, which she enters or, if the dialog has filled it in, checks
- a new bucket name that is unlikely to be in use
- a **Google Cloud region**, where she keeps the default `us-east5` or selects another

These are worth settling before she clicks **Continue**. After that click, the only way to change any of the three is to delete the storage destination, the Console's term for Anthropic's record of the bucket, and connect it again.